# Projecting the cost of a Claude configuration before running it

A cost-reduction search over Claude model tiers and effort levels saves money by leaving most cells unrun. Once some cell has passed the eval's quality floor, its cost c* becomes the bar, and only cells projected below c* are probed. The search is therefore only as good as its projections.

A projection is built from *billing texture*: the candidate tier's token prices multiplied by a measured token profile. The profile must come from the same effort level as the candidate. A low-effort candidate uses the profile recorded on a low-effort cell.

Two shortcuts distort the estimate, in opposite directions.

- **Borrowing the incumbent's profile at another effort.** This inflates the candidate by about the effort ratio. In one measured case, with the incumbent at higher effort, the estimate was 2.8× too high. Recomputed at matched effort, the candidate came out cheaper than the incumbent.
- **Relying on priors with no measurement.** One measured program found its early projections about 2× optimistic. Estimates that are too low leave cells under c* that do not belong there, so too little gets pruned.

These figures show the likely size of the error, and they should be re-measured on the app's own eval.

Because projections can be off, a pruned cell is deferred, not deleted. When the projections recalibrate, the cell can return to the search.

Effort matching also matters for the extension tier, the one kept above the grid. Its low-effort cell is probed before stopping when the top row's low cell failed and that row's passing cells price close to the extension tier. That probe is the search's single upward step, and nothing else recovers a tier that the initial cost screen wrongly left out.